Scheduled messages, bookmarks and pins in Zoom Team Chat have only plain granular OAuth scopes, with no `:admin` form, in the scope reference of the Zoom plugin in `anthropics/knowledge-work-plugins`. Scheduled messages are listed with `team_chat:read:list_scheduled_messages` and deleted with `team_chat:delete:scheduled_message`. Bookmarks are listed with `team_chat:read:list_bookmarks` and added or removed with `team_chat:update:bookmark`. A channel's pinned history messages are listed with `team_chat:read:list_pinned_messages`, and operations on a channel message use `team_chat:update:pin_message`.